A music-licensing catalog tool has to decide which of two Claude API workspaces handles each record label's requests. One label's record has come back with no status in it at all, and the developer wonders whether empty means fine.

It doesn't. For an end customer who applied to Anthropic for zero data retention (ZDR), the user profile must show exactly this before any traffic moves to the workspace with ZDR:

```json
{
  "programs": {
    "efs": {
      "features": {
        "data_retention_exemption": {
          "status": "active"
        }
      }
    }
  }
}
```

A different value at `programs.efs.features.data_retention_exemption.status`, or a missing one, keeps all of the label's requests in the workspace with 30-day retention. Even `active` has a limit: if the label serves Claude to its own customers, only its internal use moves, and the rest stays at 30-day retention.